**Heard the Enterprise Analytics API is "legacy." All of it?**

*Someone on my team wants to rip out our whole integration. We read active-user summaries and also `user_usage_report`.*

Only part of it is legacy, and even that part still works. Four cost and usage report endpoints under `/v1/organizations/analytics/` carry the legacy label: `usage_report`, `cost_report`, `user_usage_report` and `user_cost_report`. They remain supported.

The other Claude Enterprise Analytics API endpoints are not legacy, so your active-user summaries can stay as they are. Your `user_usage_report` calls can keep running too. For any new integration that needs token usage or cost, build on the Usage and Cost Analytics API instead. Anthropic's guide "Migrate from the Claude Enterprise usage and cost reports" covers moving an existing integration over.